**We run Claude Sonnet 4.5 on Amazon Bedrock, and it's marked deprecated. I've been planning our migration around the Claude API retirement schedule. Same dates, right?**

The dates aren't necessarily the same. Amazon Bedrock is a partner-operated platform, and on such platforms the partner sets the lifecycle dates for Claude models. Those dates can differ from the Claude API schedule.

Anthropic's Model deprecations page defines the lifecycle terms, Deprecated and Retired. For the current retirement date of Claude Sonnet 4.5 or any other model on Bedrock, use Amazon Bedrock's model lifecycle page at `https://docs.aws.amazon.com/bedrock/latest/userguide/model-lifecycle.html`, and plan your Bedrock migration around the date it gives.